**Getting 400, 401 and 403 while setting up calls to the Compliance API's Security posture results endpoint. What triggers each?**

Errors from `GET /v1/compliance/organizations/{organization_id}/security_posture` use the standard Compliance API error body.

A 400 `invalid_request_error` has three causes: `anthropic-version` is absent or invalid, the Compliance API is not enabled for the parent organization, or the request includes a query parameter. Fix whatever `error.message` names.

A 401 `authentication_error` means the key is missing, is not recognized, or is neither a Compliance Access Key nor an Admin API key. Put a valid Compliance Access Key in `x-api-key`.

A 403 `permission_error` means the key may not call this endpoint, most often because it has neither `read:compliance_org_data` nor `read:org_audit`. Use a key that holds either scope.